**At what point in an Activity Feed backfill do I save my checkpoint? (Compliance API, paging into older records.)**

Save it last. Begin from your stored cursor, or omit `after_id` to start from the beginning. Request pages with `after_id=<last_id>` until `has_more` is `false`, and persist the final `last_id` only once every page that it covers has been stored. In pseudocode:

```text
cursor = stored_cursor
loop:
  if cursor is not null:
    page = GET /v1/compliance/activities?after_id={cursor}&limit=100
  else:
    page = GET /v1/compliance/activities?limit=100
  store(page.data)
  if page.last_id is not null:
    cursor = page.last_id
  if not page.has_more: break
persist(cursor)
```

The loop is driven by `has_more` and `last_id`, and `persist(cursor)` runs after all the `store` calls. Because activities sort newest first, each pass reaches older entries.